An infrastructure architect at a bank has been told to get off the big machine in the data center. Her inventory shows three kinds of things to move: stored data, the systems that handle transactions, and the jobs that run in bulk.

Anthropic's financial services guide to building autonomous AI agents says mainframe to cloud transitions accelerate through comprehensive ecosystem analysis. Claude agents work with the AWS Mainframe Modernization service, and the guide gives a destination for each item on her list:

- Datasets are mapped to Amazon S3.
- Legacy transaction systems are converted into containerized microservices.
- Batch jobs are transformed into workflows.

The guide places this under code modernization and legacy system migration, where it says AI agents help organizations modernize gradually without risking critical operations.